**Review runs on a GitHub organization's row (Claude Code Review)**

The **Review runs** setting on a GitHub organization's row turns on Claude Code Review for that whole organization. An Owner or Claude Ship admin of the Claude organization opens **Organization settings > Claude Ship** on claude.ai, finds the organization in the **Repositories** table, clicks **Edit** on its row, selects an option, and confirms. Code Review then covers the repositories there that the Claude GitHub App can access, including ones added later. This can raise spend significantly. It requires a github.com organization, a connected GitHub account that owns it, and a monthly spend limit.